Skills hold task-specific instructions for agents built on the Claude API, and Claude loads them only when they are relevant. Each skill is a folder containing a `SKILL.md` file. By default, the skill's description is the part that sits in Claude's context. When a task calls for the skill, Claude reads the full file and gets the complete instructions at that point.